`prior-auth-review-skill` from Anthropic's anthropics/healthcare repository follows a fixed sequence when invoked. It checks for incomplete requests and auto-resumes one if found, collects the prior authorization request details, runs Subskill 1 (Intake & Assessment) and then Subskill 2 (Decision & Notification), and outputs the authorization decision package. Progress is saved in waypoint files, one per subskill:

```
waypoints/
├── assessment.json          # Subskill 1 output (consolidated)
└── decision.json           # Subskill 2 output (final decision)
```